Sana wanted everyone on her web team to load both instruction files, so she committed a plugin option to the repository's `.claude/settings.json`. Nothing changed for anyone.

The location is the problem: Claude Code does not read a project's `.claude/settings.json` for plugin options. The option she wants belongs to agents-md, the built-in plugin that reads `AGENTS.md` as project instructions, and there are two ways to set it.

In `/config`, it is the row "Project instructions", a picker over the four values, each described there. By hand it looks like this:

```json
{
  "pluginConfigs": {
    "agents-md@builtin": {
      "options": { "instructionFiles": "claude-md-and-agents-md" }
    }
  }
}
```

That entry works in user settings (`~/.claude/settings.json`), in `--settings` or in managed settings. Sana should move it to one of those three places.